Verification is the last step of OneLogin SSO setup for Claude. Have a test user complete a single sign-on login and confirm that they land in your organization's workspace. If SCIM provisioning is enabled, which is possible only on Enterprise plans and eligible Console organizations, also check the OneLogin provisioning activity log to confirm that people were created in Claude. Team plans have no SCIM, so the test login is their check.